Anthropic cannot verify that a developer's plugin tools will work as intended, nor that they will stay the same, and it does not control which tools developers choose to make available. For that reason, users are told to use plugins only from developers they trust. This warning appears on the Claude marketplace listing for rally-mcp, the Rally MCP plugin.